**Q: Claude Code warns that my `CLAUDE_CODE_AUTO_COMPACT_WINDOW` value "reads as 200 tokens, so Claude Code treats it as the 100k minimum". What is my session really using?**

Your session's auto-compact window, the fill level that triggers compaction, is now the smaller of 100,000 tokens and your model's context window. The warning has the form `reads as <N> tokens, so Claude Code treats it as the 100k minimum`, and it appears because the variable takes a number without a suffix as a literal token count.

Fix it by setting at least `100000`:

```bash
CLAUDE_CODE_AUTO_COMPACT_WINDOW=200000
```

If you meant `200` as thousands, `200k` also works on Claude Code v2.1.304 or later.